**Default workspace usage is the rows where `workspace_id` is null, correct?**

Not in the beta Usage and Cost Analytics API. A null value for the default workspace was the behavior of the legacy Usage and Cost API. On `/v1/organizations/analytics/usage` and `/v1/organizations/analytics/cost`, the default workspace of a Claude Console organization is treated like any other workspace: it has a real ID that begins with `wrkspc_`.

Rows for the default workspace show that ID in `workspace_id`. To report on the default workspace alone, pass the same ID in the `workspace_ids[]` filter. Any logic that maps null to "Default" should be replaced with a match on the actual ID.